# Decision guide: getting a plugin into the place where you run Claude Code

Plugins add skills, agents, hooks, and MCP servers to Claude Code. The way to get one depends on where Claude Code is running, because some places have no plugin browser of their own.

**You switch between the terminal, local sessions in the desktop app, and VS Code on one computer.** Install once at user scope, which enables the plugin for you in every project. All three read the same settings files, so the other two have the plugin as well.

**You work in a JetBrains IDE.** Follow the terminal steps, such as `/plugin install`. The JetBrains plugin runs Claude Code inside the IDE's terminal.

**You run `claude -p` non-interactively.** Use `claude plugin` commands in the shell to install and manage plugins. Sending `/plugin` only produces the reply `/plugin isn't available in this environment.`, although plugins you installed earlier still load.

**You build with the Agent SDK.** Load plugins through the SDK's plugin option.

**You wrote the plugin and want to try a copy on disk.** Skip installation and start Claude Code from your shell with `--plugin-dir`, which loads the plugin for one session.

**You want the plugin tied to your claude.ai account.** Turn it on for that account. Plugins you enable there, along with those your organization enables for its members, sync in the background each time you start a terminal session while signed in with that account. In Cowork sessions they download when the session starts. The reverse doesn't happen: anything installed with `/plugin` or `claude plugin install` remains on that machine and isn't added to your claude.ai account.